An agent that another company runs, or that sits behind a different team's endpoint, gets flagged and left unedited during a move toward one agent loop. Verdicts on subagents need support in the form of a file and line or a number taken from the traces, and inferences are marked as inferences. The work runs on the team's existing evals, runner and idioms, with no framework brought in. All three rules hold in every step of the `single-agent-loop` skill that Anthropic publishes in its single-agent-loop-kit repository.